**Q: Experienced Claude Code user here. Do I have to choose between skills, MCP and memory, and what does Vercel do?**

Andrew Qu, Vercel's Chief of Software, doesn't see it as a choice. In his view skills, MCP and memory are not replacements for each other. All of them ladder up to providing more context for coding agents, so that people can work faster with tools they already know. Vercel's own packaging reflects this. The company ships a Vercel plugin for Claude Code that bundles three things: the Vercel MCP, skills for Vercel's libraries and platform, and built-in sub agents.